Owners deciding how to assign seats on a Claude Team or seat-based Enterprise plan can look at each member's usage patterns before they do. The information appears alongside the individual monthly limits for usage credits, the paid usage that continues past a seat's allowance, in the Spend limits by user section. The column to read there is labeled MTD Spend.